One irreversible side effect awaits some Claude Enterprise organizations that want Claude Code cloud sessions, cloud scheduled tasks, or Remote Control under their Business Associate Agreement with Anthropic. BAA coverage of those features requires the unified HIPAA configuration to be applied, and applying it also ends an existing retention arrangement, with no way to undo the change. The arrangement that ends is Zero Data Retention for Claude Code, so the warning concerns organizations that have it.